`evaluated_permission` arrives on the `agent.custom_tool_use` event in Claude Managed Agents and tells the application whether the call is allowed. A custom tool is one the developer's application runs itself, so the application reads this field first. Only an allowed call leads to running the tool, after which the result goes back in a `user.custom_tool_result` event.